**One unpaginated response, or a string without quotes?**

Perhaps you want the JSON body exactly as the Claude API returned it, with no automatic fetching of later pages. In the `ant` CLI, that is `--format raw`, and on a list endpoint it also points any `--transform` GJSON path at the pagination envelope in place of the individual items. Perhaps you only want a string result to print without its surrounding JSON quotes, the way `jq -r` prints one. That is `--raw-output`:

```bash
ant beta:agents retrieve --agent-id "$AGENT_ID" --transform id --raw-output
```

Agents, used in this example, are a beta resource.